**Q: Upgrading to `computer_toolset_20260801`. Anything to change in how I return screenshots?**

Check that you resize them yourself. With `computer_toolset_20260801`, and likewise `browser_toolset_20260801`, a screenshot over the model's limits is rejected when you return it as a `tool_result`; Claude doesn't resize it. Earlier computer tool versions downscale such a screenshot like any other image, which may have hidden the issue until now. Under any version, shrink the screenshot to fit before returning it, then scale Claude's coordinates back up to your screen before clicking. The limits are a 2576 px long edge and 4784 visual tokens on Claude 4.7 and later models, and 1568 px and 1568 tokens on all others.